**Q: Oops. A cleanup job of mine removed `/preferences/formatting.md` from our agent's memory last week. Is it gone for good?**

Not necessarily. In Claude Managed Agents memory stores (beta), the saved snapshots of a memory, called memory versions, survive its deletion. Retrieve the version you want and hand its `content` to create, `POST /v1/memory_stores/{memory_store_id}/memories`. Use create here, not update, because the parent memory has been deleted. In Python, with `version_id` identifying the snapshot and `store` the memory store:

```python
old = client.beta.memory_stores.memory_versions.retrieve(
    version_id,
    memory_store_id=store.id,
)
client.beta.memory_stores.memories.create(
    store.id,
    path="/preferences/formatting.md",
    content=old.content,
)
```

The catch is retention: recovery works only while that version is still kept. A version is kept for 30 days from when it was written and might be deleted afterward.